Whether an upload to the Claude API can be retried depends on how Ruby code hands over the data. The Anthropic Ruby SDK can't rewind a pipe, and it has no way to tell a pipe's descriptor from a file's, so it turns retries off when an upload parameter receives a raw `IO` descriptor. The other accepted forms are a `Pathname`, a `StringIO`, the raw contents themselves, and an `Anthropic::FilePart`, any of which can be the `file:` argument of `anthropic.files.upload`.